An advertising policy analyst is reviewing an example moderation system and wants to know who wrote the rules behind its test results. In particular, he wonders whether the rules for ads were authored by a person or produced by a model.

In the evaluation for the content moderation cookbook in the anthropics/claude-cookbooks repository, the answer depends on the domain. A ruleset here is a written content policy turned into rules that a program can enforce. The ad_creatives domain uses a hand-written ruleset, stored at:

```
data/ad_creatives/rules.golden.json
```

The other two of the three domains get their rules differently. Claude compiles them the first time the evaluation runs, and the output is cached under `evaluation/compiled/`. The analyst can read the ad rules in `rules.golden.json` right away. For the remaining two domains, he runs `python evaluation/run_eval.py` once and then looks in `evaluation/compiled/`.